**Excluding suspicious zeros from an eval fairly**

Some eval attempts on a Claude-powered app finish with a score of 0 after far less elapsed time and far fewer requests than the task normally needs at minimum. Such zeros can be filtered out as anomalies under two conditions. The filtering rule must be fixed in advance of any scores, and the unfiltered number must be reported beside the filtered one. A rule committed to this way is a pre-registered scrub predicate.